Some hosted MCP (Model Context Protocol) servers authenticate with a static token and not with an OAuth browser sign-in. Claude Code takes that token at add time, as part of the command that registers the server. The token goes in as a bearer value in an `Authorization` header, and the flag on `claude mcp add` that carries it is `--header`:

```bash
--header "Authorization: Bearer <token>"
```